Authentication requirements on a self-hosted Claude Managed Agents server vary by what is being reached. The console, a webpage on the API address and port, loads for anyone who can reach it, but doing anything in it takes a sign-in through your identity provider. The Prometheus metrics endpoint, off by default, asks for no credential. The listener for the egress gateway, which is an optional proxy between sandboxes and the internet, is also off by default and asks for the gateway's key.